**Q: I assumed the leads of the MCP Progressive Disclosure Working Group had the final word on design questions, like how a grouping extension should work. True?**

That belief is mistaken. Technical design decisions that fall within the scope of the Model Context Protocol (MCP) Progressive Disclosure Working Group are made by WG consensus, not by the WG Leads acting alone. The leads have autonomy over meeting logistics and scheduling, proposal prioritization, and in-scope SEP triage and closure. Design within the group's area, which is how MCP primitives (Tools, Resources, Prompts, Tasks) could be organized beyond flat lists, is settled by the group agreeing. When a design turns into a change to the MCP spec, Core Maintainer approval is needed on top of consensus.